**Q: About to kick off the full end-to-end eval in the Claude RAG cookbook notebook. Is this a coffee break or an afternoon? Anything that could go wrong?**

It's a coffee break. In the recorded run of the July 2024 Claude Cookbook guide "Retrieval augmented generation", the 100-question end-to-end evaluation of Level 3 (summary indexing plus re-ranking) took 10:31, about 10.5 minutes, or roughly 6.3 seconds per question. That run used Claude 3 Haiku for generation and Claude 3.5 Sonnet as judge.

The evaluations are meant to mirror a production evaluation system, so they can take a while. Running them in full may hit rate limits, depending on your usage tier. If you want to conserve tokens, consider skipping the full end-to-end eval.